Every 5 minutes an issue poller looks for approved GitHub issues and sorts them by votes. Reactions drive both parts of that selection: users react to a feature-request issue to vote on its priority, and an authorized user adds a reaction to approve it. This is how the Long-Horizon Coding Agent Demo, an archived agent system in anthropics/riv2025-long-horizon-coding-agent-demo, determines what gets built.